**Worked example: interpreting a policy update on a Claude Code agent**

An owner edits the organization-level Claude Code agent, and the Compliance API feed at `GET /v1/compliance/activities` returns this activity, abridged:

```json
{
  "type": "ccr_agent_updated",
  "agent_id": "cagt_01HX...",
  "slack_alias": "",
  "guest_policy": "channel",
  "delegation_result_policy": "review"
}
```

Begin with `slack_alias`, the word that triggers the agent in Slack. Its presence shows that this update changed it, and the empty value means bare "@Claude" mentions now get a response.

Next is `guest_policy`, which also appears only when changed. It applies to Slack channels that include guest users and to Slack Connect channels shared with other organizations. With "channel", the agent answers from that channel's own content and configuration alone. Had the value been "allow", Slack Connect channels would still receive "channel" access at most. "restrict" is another possible value, and "default" would mean the agent-specific policy was removed so that the agent inherits the surrounding default.

Last, `delegation_result_policy` is the review policy for Claude Tag tasks that use a member's personal connectors. The value "review" has members review every result. Under "choice" each member decides, under "direct" reviewing every result is not offered, and "default" reports that the update removed the agent's own value. Owners set this policy on the organization-level agent for the whole organization, and it takes effect only on the Enterprise plan. Its presence rule differs slightly from the other two fields: it appears when the update included it.

The reading is that the agent responds to plain "@Claude", stays within channel content where guests or other organizations are present, and, on Enterprise, has members review every such result.